An auto parts seller found a bad line in a test basket: the homegrown chat helper had added a brake pad under a product ID that the catalog had never contained. It had also promised that the part was in stock.

Both faults are addressed in the Claude for commerce shopping agent, which belongs to an open-source blueprint that you fork and adapt. The agent states products, prices, availability, and store terms only from tool results in the conversation. A stock claim about a brake pad therefore has to rest on something that a tool returned.

Cart writes have their own rule. They accept a product ID only if a catalog tool or an order tool returned that ID in the same session, so a made-up identifier cannot be written to the cart. The implementation is at github.com/anthropics/commerce-agents.